**Previewing a Zoom Commerce order sounds read-only, so the read scope is the one listed for it, correct?**

It is the write scope. The Zoom plugin's granular OAuth scopes reference, found in Anthropic's knowledge-work-plugins repository, lists `zoom_commerce:write:order:admin` for previewing delta order metrics and subscriptions in an order. That same scope is given for creating a subscription order for a Zoom partner. The read scope, `zoom_commerce:read:order:admin`, is listed for the other two order endpoints: getting order details by order reference ID and getting all orders for a Zoom partner.